**The Security posture page breaks controls out by product. Which field in the Compliance API response lets me build the same breakdown for my dashboard?**

No field does. Those product groups cannot be reconstructed from the response of `GET /v1/compliance/organizations/{organization_id}/security_posture`. Each control has exactly one grouping field, `section`, with values such as `identity_access`, and the page does not form its groups from sections alone.

Grouping by `section` is still a valid way to count. Expect rows that differ from the ones on the page. In Python, with the parsed response in `body`:

```python
from collections import Counter

by_section = Counter(c["section"] for c in body["controls"])
```